A resource can exist and still be unreachable by its ID through the Claude Tag API (beta, Claude Enterprise only). Take a workspace in your Slack Enterprise Grid that isn't set up yet: passing its ID yields `404`. So does an ID for something belonging to another organization. Both receive the status that's also used when the named thing simply can't be found, so `404` alone doesn't separate these three cases.